Forwarded session metadata can't change on a self-hosted Claude Managed Agents server. The rule applies if your server forwards session metadata keys to get short-lived gateway tokens. Set those keys when you create the session, because an update that adds, changes, or removes one of them returns a `400` error.